A solution for the whole philanthropic sector, rather than only an internal fix, was the aim behind Grant Guardian, a tool built with Claude to review nonprofit finances. The organization that built it had struggled firsthand with financial due diligence while making its own grants. It also employed engineers and data scientists in-house, which its Claude Enterprise case study says few private foundations do. That organization is the Patrick J. McGovern Foundation.